**Questions and answers about the PGA – Play Golf app for Claude**

*Where is it listed, and how is it labeled?*
PGA – Play Golf appears among the plugins in the Claude marketplace. Its tagline is "Find a golf coach."

*Who does the coaching?*
Coaching is personalized and comes from a PGA of America Golf Professional. The app helps find one who matches the user's goals, skill level, location and schedule.

*Which tools does the app provide?*
There are four. Two have names that begin with "search": `search_golf_coaches` and `search_golf_programs`. One begins with "get": `get_golf_coach_availability`. The remaining one begins with "book": `book_golf_lesson`.

*Is searching limited to coaches?*
Going by the tool names, it is not. Alongside the coach search tool, the app has `search_golf_programs`, which is named for golf programs.

*What does the listing say about learning from the internet?*
It allows that online tips and videos can help. It then claims that the most effective route to lasting improvement, and to playing better golf with confidence, is taking a lesson with the right coach.

*What does the listing say a professional adds?*
It credits PGA of America Golf Professionals with expertise and on-course insight. By the listing's account, those qualities help a golfer see their game more clearly and improve where it matters most.